An integration developer at a plant is reading a data format and asks why it records which CAD system was used when only one is available. The field she is looking at is `cad_backend`, in the header of the variant manifest defined by the claude-for-manufacturing plugin (GitHub repository anthropics/claude-plugins-official). A variant manifest lists the design variants that the `design-space-explore` skill passes to the `trade-study-report` skill.

Fusion is currently the one implementation behind the CAD adapter interface, and the optional field allows `fusion` or `none`:

```yaml
cad_backend: fusion
```

The contract keeps `cad_backend` deliberately, even with a single backend. If another CAD connector appears later, it drops in as a new enum value and no redesign is needed.